An operations analyst at a moving company, Leila, has been asked to write down exactly what Claude could call on if the firm connected its Trainual account. A general description will not do; her manager wants every name.

The Claude marketplace listing for the Trainual plugin gives the full set. The plugin provides 15 tools:

```
fetch_curriculum_assignments
fetch_curriculums
fetch_goals
fetch_groups
fetch_meeting_items
fetch_meeting_transcripts
fetch_meetings
fetch_profile_documents
fetch_responsibilities
fetch_scorecards
fetch_softwares
fetch_update_assignments
fetch_update_templates
fetch_users
search_content
```

Fourteen of the names begin with `fetch_`, and the remaining one is `search_content`. Three of them refer to meetings (`fetch_meetings`, `fetch_meeting_items`, `fetch_meeting_transcripts`), two to curriculums, and two to updates. Leila also notes the condition that the listing states for the plugin: access follows the user's Trainual permissions.